Decision Tree Planning is Phase 6 of the Skill 9 Meta-Framework in the scientific-problem-selection skill of Anthropic's Bio-Research plugin. It uses Skill 5 and takes about 2 days. The steps are to map the project's decision tree, identify major branch points, set criteria for each decision, establish a Level 1 / Level 2 rhythm, create protocols for getting unstuck, and produce a Decision Tree Map of 1-2 pages. The phase includes no major literature search unless the researcher identifies specific decision points that need technical information.